**Timeline: from buy list to closing offer in inventory-planner**

The final stages of the inventory-planner skill, from Anthropic's small-business plugin, run in this order after the reorder quantities are worked out.

**First, the buy list.** The owner sees the total dollar amount and the number of items about to stock out before anything else. Items to order now come next, then items to order soon, then slow movers, then whatever has too little history to judge.

**Alongside it, the artifact.** The same list is rendered in HTML in the house style from `../../shared/artifact-style.md`. Its stockout table is sorted by stockout date and set in mono tabular-nums numerals. Status pills mark urgency as order now, order soon, fine or past the point of no return. A reorder panel gives quantities and dollar totals, and a slow-movers section shows the cash tied up. The chat summary remains.

**Next, approval.** Claude states the vendor, the line items and the total, then waits for an explicit yes. Purchase orders commit money and vendor emails carry the owner's name, so neither goes out unapproved.

**Last, the close.** One line records what was decided: the total buy and the items about to run out. Claude then offers the most relevant next step with its exact trigger phrase, which is "reorder" (`/restock`) when the owner wants POs drafted and sent end to end. Up to two more may follow, such as "cash forecast" (`cash-flow-snapshot`) or "pay the bills" (`/pay-the-bills`). Three offers is the maximum, and one already declined in the session is never repeated.